**Decision guide: does the monday CRM plugin cover a CRM upkeep job?**

A team that keeps its customer relationship management (CRM) records in monday can check an upkeep job against the monday CRM plugin, which appears among the plugins in the Claude marketplace on claude.com. The answers below follow what the plugin's marketplace listing says.

**Is the CRM in monday?** The plugin exists to let people run their monday CRM, and the way they run it is plain language.

**Is the condition of a board in doubt?** Auditing board health is one of the tasks that the listing names.

**Is the data messy?** The listing says the plugin can clean up messy data, and that it does so in bulk.

**Do deals need updating after a meeting?** Meeting notes can serve as the input, since the plugin is described as turning them into deal updates.

**Does it matter which connector is underneath?** The listing answers this in its last sentence: "Built on the official monday MCP connector." MCP stands for Model Context Protocol, and the connector named is the official one for monday.

A job that involves a board audit, a bulk data cleanup or deal updates drawn from meeting notes therefore matches a task that the monday CRM plugin's listing describes.